An invoice-processing service on Claude Opus 4.8 guarantees that its extraction function runs by naming it in `tool_choice`. After switching to Claude Opus 5.6, both the main request and the step that counts tokens beforehand fail with a 400 error:

```text
tool_choice: type "tool" and "any" are not supported for this model.
```

Claude Opus 5.6 doesn't support forced tool use. The `tool_choice` types `any` and `tool` are both rejected, and the token counting endpoint rejects them as well, which explains the second failure. Code migrating from Claude Opus 5, 4.8, 4.7, 4.6, 4.5, 4.1 or Claude Sonnet 5 is affected.

The service should change the type to `auto` in both places, use strict tool use or structured outputs, and state in the prompt when the extraction tool applies. It also has to handle a response without a `tool_use` block.